**Q: Has anyone measured what the answer format alone does to a Claude agent's bill?**

Anthropic did, using a small agent that triages bug reports on an earlier Claude model. The model and tools stayed fixed, and only the final-answer instruction changed, with three runs per instruction:

| Final-answer format | Cost per run |
| --- | --- |
| One line | $0.49 USD |
| Two lines (the original) | $0.57 USD |
| Memo with six headed sections | $1.40 USD |

Against the correct labels, all three formats were 78% to 85% correct, and they fell within run-to-run noise of each other. The memo cost nearly three times as much as the one-line answer with no measurable accuracy gain, so format moved the price far more than the results.